Three teams at a music streaming company each built a worker for the same playlist-curation agent, one in Python, one in TypeScript and one in Go. During an outage of the shared catalog server, one team saw errors far earlier than the other two and suspected a bug.

All three behaved as expected for a Claude Managed Agents self-hosted worker (beta). The catalog is a wrapped MCP server, and none of the MCP clients had a timeout, so each hung call became an error tool result only when its SDK's backstop fired:

| SDK | Backstop | Fires after |
| --- | --- | --- |
| Python | The worker's tool call limit | 325 seconds |
| TypeScript | The MCP SDK's default request timeout | About a minute |
| Go | The worker's tool call limit | 325 seconds |

The TypeScript team was the early one. Each team can stop relying on its backstop by setting a timeout on its MCP client.